Amara, a cloud engineer at a freight logistics firm, is reviewing IAM changes for the Claude apps gateway. A colleague has just attached AWS content filters to the gateway's Bedrock traffic, and she is asked whether the existing `bedrock:InvokeModel` and `bedrock:InvokeModelWithResponseStream` grants are enough.

One more permission is needed. When a Bedrock upstream (the `provider: bedrock` entry in `gateway.yaml`) has a `guardrail` block naming an Amazon Bedrock guardrail, she must grant `bedrock:ApplyGuardrail` on that guardrail. The grant goes to whichever principal signs that upstream's requests:

- Ordinarily, that is the gateway's own AWS principal, such as the IAM role that `auth: {}` picks up.
- If the upstream uses `assume_role`, it is the role named in `role_arn`.

Amara's upstream uses `assume_role`, so she adds the permission to the `role_arn` role. The `guardrail` block itself requires Claude Code v2.1.281 or later on the gateway server.